**Is there a way to get a Plotly Dash app online straight from a chat with Claude?**

Yes. The Claude marketplace lists a plugin called Plotly Cloud, at claude.com/marketplace/plugins/plotly-cloud, and that is its purpose. The listing sums it up in one line: "Build and deploy Plotly Dash apps to Plotly Cloud from a conversation with Claude."

The name refers to two things. Plotly Cloud is the name of the plugin in the marketplace, and it is also the place where the finished Dash apps are deployed. The plugin covers both stages of the job, building the app and deploying it, and both happen within the conversation. The listing page has an "Add to Claude" link.